**If I stay under 20, 24 and 16, is my schema guaranteed to be accepted?**

*We built a CI check around those three numbers for Claude Sonnet 5, and I'd like to treat a pass as proof.*

A pass is necessary, but it isn't proof. For structured outputs on Claude Sonnet 5 and the other earlier models (Claude Mythos Preview and anything versioned 5.5 or lower), the three published complexity limits are 20 tools with `strict: true`, 24 optional parameters, and 16 parameters with union types, each measured per request. Additional internal limits apply along with them, and your check doesn't cover those. Should a request come back with `Schema is too complex for compilation.`, start simplifying by making parameters `required` wherever possible.